**Review: An MCP Authorization Flow That Accepts URL-Formatted Client IDs**

A team submitted this flow for a Model Context Protocol (MCP) authorization server that supports OAuth Client ID Metadata Documents, where a client identifies itself with an HTTPS URL that serves its JSON metadata. The reviewer compared it with SEP-991 (created 2025-07-07, Final, kept as a historical record; the current MCP specification is authoritative).

```text
1. Receive a request whose client_id is an https URL
2. Fetch that URL immediately and read the whole response
3. If the fetch fails, show an error page
4. Ask the user to log in
5. Show "Allow <client_name>?" and wait for approval
```

**Steps 2 and 4 are in the wrong order.** The best practice in SEP-991 is to retrieve client metadata only after the user has been authenticated. Move the login ahead of the fetch.

**Step 2 has no protection against server-side request forgery (SSRF).** The URL comes from an unknown client and could target an internal endpoint. Four defenses are missing: URL validation, a cap on response size, a request timeout, and a rate limit on outbound requests.

**Step 2 also skips required checks.** The server must confirm that the document's `client_id` matches and that the redirect URI matches one listed in the document.

**Step 3 leaves no record.** Failed metadata fetches should be logged so that operators can monitor them.

**Step 5 shows only a name.** For phishing prevention, put the client's hostname in a prominent place. Consider adding warnings for domains that are new, unknown or localhost. Localhost deserves care because an attacker can present a legitimate client's metadata URL and bind the same port, so the user still sees the correct name.